**Q: Who won the Built with Opus 4.7 hackathon, and what sort of things did people build?**

First place in the Built with Opus 4.7 Claude Code hackathon went to Medkit, built by Bedirhan Keskin. Wrench Board by Alexis Chapellier took second, and Maieutic by Paula Vásquez-Henríquez took third. The event was virtual, and Anthropic published its interviews with the winners on June 15, 2026. The winning projects tackled six areas: medical training, electronics repair, computer science education, interactive play, home repair and factory maintenance. Among the top three, Medkit is the medical training tool, Wrench Board handles electronics repair, and Maieutic addresses computer science education.